Reviewing product metrics has its own command in the Product Management plugin from the Claude marketplace on claude.com. The plugin's listing counts tracking product metrics among the six activities it covers, together with work on feature specs, roadmaps, stakeholder communication, user research, and competitor analysis. To review those metrics, a product manager uses `/metrics-review`.